An office manager at a veterinary group looks after Claude Tag, which is Claude in Slack. She often returns from the front desk to find that a settings confirmation has closed. She is also about to let a colleague manage a channel and does not want to cut off his other access by surprise.

The Claude Code 2.1.295 changelog recorded two relevant Claude Tag changes. The settings confirmation cards that Claude posts in a Slack channel stay open for 30 minutes instead of 10, so a 20-minute absence leaves the card open.

Claude Tag admin settings also gained a confirmation. It appears before adding a channel manager moves that member to Custom roles. The move can remove the member's other access, so she reviews what her colleague has before confirming.